**My Java tool adds two doubles. Can the lambda I give the Claude tool runner just return the sum?**

No. In the Anthropic Java SDK, the function inside a `BetaRunnableTool` returns a `BetaToolResultBlockParam.Content`, so a bare number is the wrong type. For text results, wrap a string with `BetaToolResultBlockParam.Content.ofString(...)`. A numeric value needs one extra step first: convert it with `String.valueOf`.

```java
BetaRunnableTool calculateSum = BetaRunnableTool.of(
    CalculateSum.class,
    input -> BetaToolResultBlockParam.Content.ofString(
        String.valueOf(input.a + input.b)));
```

In this code `CalculateSum` is the input class with public `double` fields `a` and `b`. The tool runner, a beta helper that runs tools and returns their output to Claude, sends the string as a single text content block. Structured data such as a JSON object is likewise encoded as a string first.